**Q:** My provisioning script enables Claude in new Slack channels on Monday, and a separate job grants tool access at the end of the week. Any problem with the gap?

**A:** Close that gap. In the Claude Tag API (beta, Claude Enterprise organizations only), a channel gets access through Bundles, which are named sets of access. Turning Claude on in an approved channel takes two steps that belong together. First, set up the channel with `enabled` (`Enabled` in C# and Go) set to `true`. Right after that, attach every Bundle that the channel needs.

The timing matters because Claude's first session in the channel should have its tools. Move the Bundle attachment into the Monday script, directly after the setup request.